**Q: My `roll-dice` Agent Skill shows up in VS Code's Copilot Chat, but when I ask for a d20 roll the agent replies with a number and never runs the terminal command. I thought every model had to follow a skill's instructions. Is my skill broken?**

Not necessarily. Tool-use reliability, meaning how consistently a model runs commands when told to, varies across models. Some follow skill instructions and run commands consistently, while others may attempt to answer on their own.

When the agent responds without running the skill's terminal command, try selecting a different model from the model dropdown in GitHub Copilot Chat and ask "Roll a d20" again. If the agent then asks for permission to run a terminal command, allow it so that the command produces the number.